A travel-booking site has two Claude workloads: a live chat widget that calls the Messages API, and a background itinerary agent on Claude Managed Agents whose `model` object contains `speed: "fast"`. The team is moving both to Claude Fable 5.2 and wants to know which speed options carry over.

The two workloads need different treatment. Claude Fable 5.2 and Claude Mythos 5.2 both support fast mode in Messages API requests, so the chat widget can use it, once the team confirms fast mode is available for that model on its platform. For the Managed Agents agent, the team should delete `speed: "fast"` from the `model` object as part of changing the agent's model.

Priority Tier is a separate matter: neither Claude Fable 5.2 nor Claude Mythos 5.2 is supported on it, so capacity plans for these models can't count on that tier.